**My habit is to generate one API key and paste it everywhere: laptop, CI, servers. Is that still the way to authenticate to the Claude API?**

An API key is the fallback, and the credential should be chosen by where the code runs. On your own machine, sign in with Anthropic's CLI, `ant`. In CI, or on a server that has an identity provider, use Workload Identity Federation.

A Developer API key is meant for the situations that neither method covers. One example is a tool that needs a key. Applied to your setup, the laptop gets a CLI sign-in, the CI pipeline and any servers with an identity provider get Workload Identity Federation, and a Developer API key handles only what remains.